The `tool_runner` method on `client.beta.messages` in the Claude API's Ruby SDK takes `model`, `max_tokens`, `tools` and `messages`. The `tools` array holds instances of `Anthropic::BaseTool` subclasses, such as `GetWeather.new`. The resulting runner, a beta feature, executes tool calls and delivers Claude's messages through `each_message`. A content block is text when `block.is_a?(Anthropic::Beta::BetaTextBlock)` is true.

```ruby
runner = client.beta.messages.tool_runner(
  model: Anthropic::Model::CLAUDE_OPUS_5_6,
  max_tokens: 1024,
  tools: [GetWeather.new, CalculateSum.new],
  messages: [
    {role: "user", content: "What's the weather like in Paris? Also, what's 15 + 27?"}
  ]
)

runner.each_message do |message|
  message.content.each do |block|
    puts block.text if block.is_a?(Anthropic::Beta::BetaTextBlock)
  end
end
```